# Troubleshooting 404s and refusals on Claude Tag Slack channels (Claude API, beta)

**Setup of a channel returns 404.** `POST /v1/organizations/claude_tag/slack_channels` sets a channel up only after Claude's Slack app has confirmed it with Slack. Check whether the channel belongs to the workspace in your request, whether it has been archived, and whether the app can see it. Failing the confirmation produces the 404.

**A saved `slch_` identifier returns 404.** Claude Tag's identifier for a channel starts with `slch_` and normally holds for as long as the channel is set up. A channel that was removed and set up again has a new one, though, and a channel that is not configured can also get a new one. The old value keeps returning 404. Look the channel up by its Slack identifiers to get the current `id`. The `created_at` time stays fixed for as long as `id` does.

**A workspace update containing `reply_mode` is refused.** The reply mode sets how Claude takes part in a channel, and only channels store it. A workspace update with a value is refused, and one with null changes nothing. On a workspace the field always reads null, and no settings level passes a mode on, so set it on each channel.

**Sending `"reply_mode": null` to a channel is refused.** The channel already stores a mode, and a stored mode can be changed but never cleared. To return to Claude's default behavior, send:

```json
{ "reply_mode": { "type": "automatic" } }
```

**A channel shows null for `reply_mode`.** Nothing is stored yet, and sending null to it changes nothing. Claude follows the reply mode chosen in Slack if there is one, and `automatic` otherwise.